A legal operations manager needs to adjust the list of questions his team asks of every contract in an acquisition, and first he wants to understand how each question is written down.

In Anthropic's claude-for-legal repository, the corporate-legal plugin's tabular-review skill defines the "M&A Diligence — Standard" schema in YAML. A top-level `schema:` key holds a `name` and a list of `columns`. Every column carries an `id`, a `label`, a `type` and a `prompt`, which is the question put to each contract. Columns of type `classify` also carry an `options` list of allowed answers.

```yaml
schema:
  name: "M&A Diligence — Standard"
  columns:
    - id: term
      label: "Term"
      type: duration
      prompt: "What is the initial term?"

    - id: auto_renewal
      label: "Auto-Renewal"
      type: classify
      options: [none, annual, fixed_period, evergreen]
      prompt: "Does the agreement auto-renew? On what cycle?"
```

Here `term` has no options, while `auto_renewal` does.